**Permissions or mount: two base directory failures on a self-hosted runner**

A hung NFS or CSI mount and an unwritable directory call for different fixes on a Claude Code self-hosted runner (public beta, Team and Enterprise plans; startup check from v2.1.225). The hung mount produces a `[runner:fatal]` line reporting that the base directory check timed out, and the thing to examine is the mount's health, not permissions. The unwritable directory makes the runner exit with `cannot create or write to base directory`, which you resolve by correcting ownership or choosing a writable path. The flag behind both is `--base-dir`, whose default is `/workspace`.